**`This conversation is still filed under the worktree or folder that it left`**

`This conversation is still filed under the worktree or folder that it left` is a Claude Code message saying that the conversation remains filed under its previous location, even though it has moved on from there. Claude Code prints a command together with the message. Run that printed command when you want to resume the conversation.